**Planning note: one service, two different reasons to upgrade**

A team runs a Java service on a release of the Anthropic Java SDK older than 3.0.0. Two tickets are open: adopt a newly released Claude model, and move to Claude API version `2026-10-21`. They look similar but have different dependencies on the SDK.

**Ticket 1, the new model, can ship today.** The installed SDK has no constant for the model, but `com.anthropic.models.messages.Model` can be built from any string. These two builder calls on `MessageCreateParams.builder()` are equivalent:

```java
.model(Model.of("some-new-model"))
.model("some-new-model")
```

Both are meant mainly to bridge the time until an SDK release includes the value. The team files a follow-up to switch to the typed constant once it exists, because constants such as `Model.CLAUDE_OPUS_5` bring auto-complete and deprecation warnings.

**Ticket 2, the API version, needs a major upgrade.** The SDK sends requests with whichever API version was current when its major version was released. A new API version therefore comes with a new major SDK version, and 3.0.0 was the first to use `2026-10-21`. The team picks a release from that major line:

```kotlin
implementation("com.anthropic:anthropic-java:3.27.0")
```

**Later minor upgrades still deserve a test run.** The package generally follows SemVer 2.0.0, yet a minor version may carry backward-incompatible changes of two kinds. One affects internals that are technically public but not intended or documented for external use. The other covers changes that aren't expected to impact the vast majority of users in practice.